**Q: Which header for an OAuth token on a raw HTTP request to the Claude API? No SDK involved.**

Use the `Authorization` header with the `Bearer` scheme:

```
Authorization: Bearer <token>
```

Do not place the token in `x-api-key`. An OAuth bearer token sent through that header is one of the known causes of a 401 `authentication_error` from the Claude API. The mistake is easy to make when you adapt a script that used an API key in `x-api-key` and swap in the token without changing the header name. Since a 401 is not retryable, sending the same request again won't fix it. Remove the `x-api-key` line that carries the token and send the `Authorization: Bearer <token>` header in its place.